The inventory produced by the early reachability audit, stage 2 of the attack-surface-analysis skill in the Claude Security plugin for Claude Code, is ranked by three keys in order. Exposure comes first: an item early against more boundaries (authentication, victim interaction, required state transition) ranks higher, with pre-authentication 0-click paths at the top. Within an exposure tier, items are ordered by their count of sensitivity properties. The complexity measures are applied last.